To control what survives when Claude summarizes a conversation through on-demand compaction (beta header `compact-2026-09-04`), supply your own summarization prompt. Your text doesn't add to the API's default prompt; it takes the default's place completely. It should therefore list the details to keep and forbid tool calls. The limit is 16,384 characters, and the text must be non-blank to take effect. It goes in the `instructions` field, shown here as a Python argument to `client.beta.messages.create`:

```python
compaction={
    "type": "summarize",
    "instructions": "Keep every agreed field name and the latest open request. Do not call tools.",
},
```